**Response buffering under srt's `tlsTerminate`**

`tlsTerminate`, the option that makes Anthropic Sandbox Runtime (srt) terminate TLS in its own process, bounds the memory held for clients that are not reading. A response to such a client waits once about 1 MiB is queued for that client. It also waits once all tunnels together have 256 MiB queued. The two thresholds work the same way on Node and on Bun.